**Counting, citing and speeding up requests under ZDR or HIPAA**

Counting tokens before sending a request to Claude stays within HIPAA readiness and both zero data retention arrangements, Legacy ZDR and the beta Enterprise Frontier Safeguards (EFS) ZDR. The endpoint is `/v1/messages/count_tokens`. On `/v1/messages`, the same full eligibility holds for citations, the `search_results` source, `inference_geo` (data residency) and `effort`. Inserting a `role: "system"` message mid-conversation also qualifies, and nothing is stored server-side after the response. Switching to `speed: "fast"`, known as fast mode, leaves ZDR coverage unchanged. These ratings describe the Messages API, not Claude Managed Agents.